**My Admin API cost total looks about 100 times bigger than what we could have spent on Claude. The Cost API reports in USD, so `amount` is dollars, right?**

The currency is USD, but `amount` in Admin Cost API (`cost_report`) results is expressed in minor units, not whole dollars. Divide by 100 to get US dollars. A summed `amount` of 1250, for example, is $12.50.

The Claude Cookbook's Python example adds up the minor units first and converts afterward. Here `bucket_cost` is the sum of `amount` for one day's bucket, and `total_cost_minor_units` is the sum over all days:

```python
cost_usd = bucket_cost / 100  # Convert to dollars
total_cost_usd = total_cost_minor_units / 100
print(f"Total cost: ${total_cost_usd:.4f}")
```

Add that division, and your total drops by the factor of 100 that you noticed.